`parse()`, `json()`, `text()` and `read()` are the body-reading methods of a `.with_raw_response` result in the `anthropic` Python SDK 1.x. On `AsyncAnthropic` and the other `Async*` platform clients, all four are coroutines, so each call needs `await` in front of it. This is a breaking change from 0.x, where `raw.parse()` was called without `await` even on an async client.

```python
raw = await client.messages.with_raw_response.create(...)

# 0.x
message = raw.parse()

# 1.x
message = await raw.parse()
```

On sync clients in 1.x the same methods are called directly, with no `await`.